**Giving an agent a directory of memories**

When an agent on the Claude API needs a directory of memories that it can read as well as write during a session, the developer attaches a container to that session via `resources[]`, and the container is mounted as a directory. Such a container has its own name, and its scope is a single workspace. The Claude API calls this object a `memory_store` and manages it through beta endpoints under `/v1/memory_stores`.